Sales-assisted Enterprise is the only Claude plan for organizations with the partnership options on Anthropic's pricing page: AWS Marketplace availability, consultation, tiered incentives on committed spend, trials, and customer success support at certain spend thresholds. It is also the only one that offers invoicing with net terms as a payment option. Team and self-serve Enterprise have none of these six items.